**`customer-zdr-eligibility`: two steps in Claude Code**

The `customer-zdr-eligibility` prompt has Claude Code write the code that checks which end customers (your own customers) are eligible for zero data retention (ZDR) on Claude Platform. Run `claude update` first. Next, in the repository that builds your requests, enter:

```text
/claude-api customer-zdr-eligibility
```

It won't work with telemetry off, or when Claude Code runs through a cloud platform or a Claude apps gateway. Keep end-customer names and Anthropic's eligibility list out of Claude Code; don't paste either.